A museum's exhibit guide exists as a C# kiosk app and a Python back-office tool, with a Go rewrite planned. All of them convert content from a Model Context Protocol (MCP) server for the Claude API. One oddly formatted media item crashes the kiosk, and the developer wants to know what to catch in each language.

The Anthropic SDK's client-side MCP helpers fail during conversion when the Claude API doesn't support an MCP value. Unsupported content types, MIME types and resource links can all cause it. The error's name depends on the SDK:

- C# and Java throw `AnthropicInvalidDataException`.
- Go uses `UnsupportedValueError` and returns it as an error rather than throwing.
- Python, like the other SDKs that have the helpers, throws `UnsupportedMCPValueError`.

So the kiosk catches `AnthropicInvalidDataException` around `BetaMcp.ResourceToContent(resource)`, the Python tool handles the error around `mcp_resource_to_content(resource)`, and the Go version checks the error returned by `mcp.ResourceToBlock(resource)`.